Developers who want Claude to have skills for DevExpress XtraReports can find them in a Claude marketplace plugin. The skills target work in .NET, ASP.NET Core, Blazor, WinForms and WPF projects, and they also deal with Visual Studio designer code patterns. The plugin that bundles these XtraReports skills is called Dx Reporting, and its marketplace page carries an "Add to Claude" button.